To keep things simple, the back-end engineer of a scuba-trip briefing app asks the identity provider for one signed token listing two recipients. The plan is to present it both when calling Claude and when completing a dive shop's account connection.

The two destinations have separate rules in Linked billing (Claude Platform OAuth, beta). The back end sends a JWT from its identity provider in two places:

- **Federation, for the Claude API:** the JWT must have the audience of the federation rule. A rule with a blank audience expects `https://api.anthropic.com`.
- **`auth.claude.com`, as the client assertion** that authenticates the app: the JWT must have exactly one audience, the app's **Expected audience**, found on its **Client authentication** tab.

A token with two audiences can't serve as the client assertion. With a blank rule audience the two values usually differ, so the engineer requests a JWT for each.